# Questions and answers: big outputs and background work in Claude Code

**A bash command printed far more text than fits in a response. Was the rest lost?**
Version 2.1.2 (January 9, 2026) changed this handling. Large bash command outputs began to be saved to disk where they had previously been truncated, which allowed Claude to read the full content.

**Did that apply only to bash?**
No. The same release persisted large tool outputs to disk as well, with full access provided through file references.

**Can the token limit on file reads be changed?**
Yes. Claude Code 2.1.0 (January 7, 2026) added the `CLAUDE_CODE_FILE_READ_MAX_OUTPUT_TOKENS` environment variable, which overrode the default file read token limit.

**How do I get a slow command out of the foreground?**
Press Ctrl+B. Backgrounding moves running work out of the foreground while it continues. In 2.1.0 the shortcut was unified across bash commands and agents, and a single press backgrounded every running foreground task at once. With a build and an agent both active in the foreground, that press affects both of them.

**What if background tasks should not happen at all?**
Use `CLAUDE_CODE_DISABLE_BACKGROUND_TASKS`, an environment variable introduced in 2.1.4 (January 11, 2026). It disabled all background task functionality. Auto-backgrounding was switched off by it, and so was Ctrl+B, so it does not fit someone who wants to keep the manual shortcut.